**Making room for screenshots and PDFs up to 20 MB in a Python agent**

To let Claude take in a screenshot or read an entire PDF, up to the 20 MB that the Read tool permits, a Python Claude Agent SDK app can avoid buffer errors by enlarging its per-message limit. A limit of `64 * 1024 * 1024` is enough for both. Some work, such as an Edit of a very large file, may bring `CLIJSONDecodeError` back, and the answer then is a still larger number. The limit goes in the `max_buffer_size` option:

```python
options = ClaudeAgentOptions(max_buffer_size=64 * 1024 * 1024)
```